**To take a single workspace off a telemetry destination in the Claude API, I have to delete the whole destination and register it again, right?**

No, a dedicated call handles that. Among the Claude API's Organization endpoints, Remove a Telemetry Destination Workspace takes one workspace off the workspace list of a telemetry destination, meaning an OpenTelemetry destination registered for the organization:

```
DELETE /v1/organizations/telemetry_destinations/{destination_id}/workspaces/{workspace_id}
```

Put the destination's ID in `{destination_id}` and the ID of the workspace being removed in `{workspace_id}`. Take care to include the full path. The shorter `DELETE /v1/organizations/telemetry_destinations/{destination_id}` is a different endpoint, Delete a Telemetry Destination, which deletes the destination together with its workspace list.